While adding web lookups to a Java birdwatching journal that uses Claude, a developer remembers only that the class name contains "search". Guessing spellings in the editor has produced nothing useful.

The names in the Anthropic Java SDK can be read from its `anthropic-java-core` jar. Listing the jar with `jar tf` and filtering without regard to case shows every class that matches a term:

```
jar tf <anthropic-java-core jar> | grep -i search
```

The term after `grep -i` is whatever fragment the developer remembers. With a class name in hand, `javap` looks up the class and its method names, given the jar as the classpath and the full class name:

```
javap -classpath <jar> com.anthropic.models.messages.WebSearchTool20260318
```

Both commands are fast enough for locating class and builder method names. A separate reflection program should not be compiled for this, because its first build is slow enough to be backgrounded in many environments.